**Q: I need a poster made. Which skill in Claude's Document Skills plugin handles that, and what file formats does it produce?**

For a poster, the matching skill is canvas-design. It creates visual art in .png and .pdf documents, and the Document Skills listing in the Claude marketplace says that it does so "using design philosophy." The skill's description tells Claude to use it when the user asks to create a poster, a piece of art, a design or another static piece, so your request is one of the cases named directly. The two formats to expect from canvas-design are .png and .pdf.